Resumable Messages has beta status on every platform that offers it: the Claude API, Amazon Bedrock, Claude Platform on AWS, Claude Models on Google Cloud in both its Anthropic managed and Google managed forms, and Microsoft Foundry. On Amazon Bedrock it covers `bedrock-mantle` and `bedrock-runtime`, with AWS GovCloud excluded. A request on a cloud platform sends the beta header `resumption-2026-10-08` in whatever way that platform accepts beta features. The resumption token, which a request sends to continue a stopped turn, counts toward that platform's request size limit.